**Q: What do I give up by pushing a log-analysis step out to a subagent in my Claude API agent?**

Two things. A subagent is a nested loop that starts a fresh prefix, so it shares no prompt cache with the parent. The parent also sees only the one line handed back and none of the intermediate material.

In exchange, the heavy tool results stay inside the nested loop instead of accumulating in the parent's history, and the subagent can run on a cheaper model. That trade suits a bulky, self-contained step, such as finding which service threw the error. Skip it when the deciding model needs the intermediate context to judge well, for example when it has to weigh the log details itself.